To print the ID and type of what is attached to a Managed Agents session, Java code has to find out what kind of resource each entry is before reading it, since the entries form a discriminated union of variants. A file is detected with `entry.isFile()` and unwrapped with `entry.asFile()`. A repository uses `entry.isGitHubRepository()` and `entry.asGitHubRepository()`. Both unwrapped objects expose `id()` and `_type()`. The entries come from `.data()` on the result of the Anthropic SDK's beta call `client.beta().sessions().resources().list(session.id())`.

```java
for (var entry : client.beta().sessions().resources().list(session.id()).data()) {
    if (entry.isGitHubRepository()) {
        System.out.println(entry.asGitHubRepository().id() + " " + entry.asGitHubRepository()._type());
    } else if (entry.isFile()) {
        System.out.println(entry.asFile().id() + " " + entry.asFile()._type());
    }
}
```